**The "Full name" field in Claude settings**

"Full name" is the field in which a Claude user edits their own name. To use it, the user logs in to their Claude account, navigates to Settings > General, edits the text in "Full name" and clicks "Save changes." On Team and Enterprise plans, nobody can make this edit on another member's behalf.